`"cache_control"` can appear on the request body itself in the Claude Messages API, as a sibling of `model` and `messages`. In that position the prompt caching marker is placed automatically on the last cacheable block of the request. This top-level form is an alternative to adding `cache_control` by hand to one specific block.

```json
{
  "model": "claude-opus-5-6",
  "max_tokens": 16000,
  "cache_control": {"type": "ephemeral"},
  "messages": [{"role": "user", "content": "<large shared prompt...>"}]
}
```